Three audiences want Omar's weekly company roundup in three forms. The leadership team reads on laptops, the warehouse supervisor pins paper to a noticeboard, and the engineers rarely leave Slack. Omar, who handles internal communications, has been reformatting the text by hand for each group.

He had Claude produce this week's digest as an interactive HTML artifact, a viewable page that Claude created in the conversation, and there are three ways to distribute it. For leadership, he shares the artifact link; the people he invites need a Claude account. For the noticeboard, the digest can be converted to PDF for printing. For the engineers, he asks Claude to post a condensed version to Slack, which he connected in Settings > Connectors when setting up the newsletter.